**`issuer_url` in Update Federation Issuer**

`issuer_url` is an optional string body parameter (minimum length 1) of the Claude API's beta Update Federation Issuer endpoint. It replaces the value that a JWT's `iss` claim is matched against for that federation issuer, a registered external OIDC identity provider. The parameter has a second role for discovery-mode issuers that have no `discovery_base`: it is also the URL from which Anthropic fetches the OIDC discovery document and signing keys. For those issuers, changing it repoints the JWKS source.

```json
{"issuer_url": "https://token.actions.githubusercontent.com"}
```